# How to translate one file under the run1-toml rulebook

These steps follow examples/run1-toml/RULEBOOK.md in anthropics/code-migration-kit-with-claude-code, the rulebook for porting the Python package toml 0.10.2 to TypeScript.

1. **Find the output path.** A module at toml/<name>.py goes to src/<name>.ts. The one special case is toml/__init__.py, which becomes src/index.ts.

2. **Keep the shape.** One Python file yields one TypeScript file, with functions and classes divided as in the original and the control flow unchanged. The rulebook's wording is "You are translating, not improving."

3. **Keep every name.** Function, class, method and parameter names stay exactly as Python has them, snake_case included. No renames are allowed, because "Parity debugging beats TS style."

4. **Stay inside the ecosystem limits.** The port has zero runtime dependencies, as toml itself does, and uses only the Node standard library. It targets ES2022 modules under a strict tsconfig committed at the repo root. Write `unknown` and narrow it instead of `any`, which is banned; an exception needs a TODO(port): justification on the same line.

5. **Mark problems and continue.** The first pass is about matching behavior, so slow code is left in place under PERF(port):. A deferred decision gets TODO(port):. Since amendment A2, a defect reproduced from the Python code gets BUG(port): <repro>. The markers must use the exact format so that they can be grepped.

6. **End the file with its status line.** Every translated file closes with:

```ts
// PORT STATUS: confidence=<high|medium|low> todos=<N>
```